A corporate development manager reading a draft valuation notices that the acquisition-based figure uses smaller earnings than the peer-based figure, yet comes out higher. Both patterns match the Task 3 valuation workflow of the initiating-coverage skill in anthropics/financial-services.

For precedent transactions, implied enterprise value (EV) is the target's last-twelve-months (LTM) EBITDA times the median LTM EV/EBITDA of the deals. The trading-comps step uses next-twelve-months (NTM) EBITDA instead, which is $550M in the workflow's made-up example. The precedent calculation there reads:

```
Target Company LTM EBITDA = $500M
Precedent Median EV/EBITDA (LTM) = 15.8x

Implied EV (Precedent) = $500M × 15.8x = $7,900M
```

That exceeds the $7,590M implied by the median trading multiple of 13.8x. The workflow notes that precedent multiples are typically 10-20% higher than trading comps because of control premium and synergies.